**I assumed thinking features fall outside zero data retention. True?**

*Q: In my notes on Claude API features, I marked streamed reasoning summaries as "not ZDR" from memory. Can someone confirm or fix that entry?*

A: Fix it. Streaming thinking summaries, the pattern that sets `display` to `"summarized"` in the `thinking` field and shows a summary of Claude's reasoning before the answer, is eligible for zero data retention (ZDR). The eligibility comes with one condition: restrictions apply to Covered Models. An accurate note would read "ZDR eligible, with restrictions for Covered Models" rather than a plain yes or no. Check whether the model you call is a Covered Model before treating the eligibility as unrestricted.